Two halves of a pet-adoption platform call the Claude API: a Java matcher and a Ruby mailer. Both should record why a request failed, but comparing the reasons against plain strings never succeeds. An error has a type (such as `rate_limit_error`), and some errors add a code naming one cause. Each SDK returns them in its own form.

In Java, `errorCode()` and `type()` each return an `Optional`, so check for a value:

```java
if (e.errorCode().isPresent()) { /* the error has a code */ }
```

In Ruby, `error_code` and `type` are symbols:

```ruby
e.error_code == :enforced_spend_limit_reached
```

When an error has no code or an unrecognized one, handle it by type or HTTP status.